# How to trace Claude's web lookups in Claude for M365 telemetry

These steps assume that the add-in for Excel, PowerPoint, Word or Outlook sends spans to your own OpenTelemetry collector, which Claude Enterprise organizations and direct-provider deployments (Amazon Bedrock, Google Cloud Vertex AI, Microsoft Foundry, or an LLM gateway) can configure. Web fetch and tool search run only with a Claude account sign-in.

1. **Select `agent.tool_execution` spans by `tool_name`.** Look for `web_search`, `web_fetch` and `tool_search_tool_bm25`. MCP connector tools cannot be picked out by name, because they all appear as `mcp_tool` with `tool.owner` `third_party`. `tool.caller` shows whether the add-in (`direct`) or the model provider (`server_tool`) ran the call, and `tool.id` identifies the invocation.

2. **Read `tool.input` for what was requested.** Both search tools record the `query`. `web_fetch` records `url_host` and the full `url` with any query string. A user name, a password and anything after `#` are removed, and the values of seven specific query parameters become `REDACTED`. Text that is not an `http` or `https` address yields no `url` and the `url_host` `unknown`.

3. **Read `tool.output` for the result.** `web_search` gives the number of results and the API's error code, or `ok`. `web_fetch` gives that code, the host, and the length of the page's data in characters, which for a PDF means its base64 text. `tool_search_tool_bm25` gives the number of results. Both attributes are truncated to the attribute size cap, and `tool.output_chars` holds the full output length.

4. **Allow for lookups with no span.** A web search run by the check behind Word's `explain_edits` tool has none. A PowerPoint slide worker (started by `delegate_slides`) that begins a web search, web fetch, tool search or code execution is stopped when that reply arrives, and the call has no span.